The founder of a specialty food business is selling, and her adviser has asked her to send notes about the company and notes about its market separately. She isn't sure where competitors go, or regulation, or the story of how she started.

The cim-builder skill in Anthropic's Investment Banking plugin (anthropics/financial-services repository) draws this line in its structure for a Confidential Information Memorandum (CIM). The Company Overview covers history and founding story, mission and value proposition, products and services, business model and revenue streams, and key differentiators and competitive advantages. The Industry Overview covers market size and growth dynamics (TAM/SAM/SOM), key industry trends and tailwinds, the competitive landscape, the regulatory environment and barriers to entry. Each runs 3-5 pages.

Her founding story and her own competitive advantages therefore go in the company notes, while rivals and regulation go in the industry notes.